**Narrow accessors and scoping parameters for custom tools**

A narrow accessor is a custom tool that returns one specific record, such as `get_policy(claim_id)`, in contrast to a dump like `get_all_policies()`. When designing tools for Claude on the Claude API, prefer the narrow form so tool results do not bloat the context. Scoping parameters extend the idea: adding `limit`, `fields` and `date_range` to a tool lets the model trim results before they ever reach the context window.